Unlinking an AWS account or Google Cloud project in Anthropic's Verification Portal is not something a platform can do for itself. Platforms create these links so that user profile IDs sent through Amazon Bedrock or Claude Models on Google Cloud (Google managed) can be tied to their user profiles. A link can also end access that Anthropic gave the account or project earlier, for example a data retention exemption. When such access already exists, the platform should ask its Anthropic account team before it links.